A front-office coordinator at an internal medicine clinic enters diagnoses into the practice's claims system. She needs to tell at a glance which code goes first and who handles any formatting her system expects.

The answer format of the `icd10-cm-skill`, from the Claude for Healthcare plugin in Anthropic's `anthropics/healthcare` repository, has Claude end its reply with the ICD-10-CM codes on their own labeled lines:

```
First-listed: E11.65
Secondary: I10, Z79.4
```

The labels make the first-listed diagnosis, which the skill defines as the reason for the visit, unambiguous. Codes appear exactly as returned by the plugin's ICD-10 Codes connector, the set of tools used to look them up, with dots included. Any reformatting for a specific claims system happens downstream rather than in the skill's answer, so that step falls to the clinic's own process.